Clicks that are offset on a Mac during a Claude computer use session can come from a mismatch between image pixels and logical screen coordinates. Suppose a full-resolution capture is sent and Claude answers with (800, 600): the logical position to click is (400, 300). Halving the returned values is one solution, and shrinking the capture by 2x before sending is the alternative. The cause is the device pixel ratio of 2 at which macOS Retina displays take screenshots.